Evidence from your own workload comes first: you have watched an Opus executor (for example `claude-opus-4-6`) skip its advisor model on tasks where a consult would have helped. Only that observation justifies adding Anthropic's Opus checkpoint, the system prompt block that increases calls to the advisor tool (beta). Without it, leave the checkpoint out, since its net effect in Anthropic's testing was roughly flat on a mixed workload.